Olga's gateway at an engineering consultancy passes traffic to Amazon Bedrock in its native format and has no route that lists models. Before rolling out Claude in Word, she planned to hand-build a static page imitating one.

That work is unnecessary. With `gateway_api_format: bedrock` or `gateway_api_format: vertex` in the manifest, the Claude Office add-ins (Claude for M365) do not call `GET /v1/models`. The add-in uses a built-in model list and sends test requests through the gateway until one model responds. Discovery through `GET /v1/models` belongs to the `anthropic` format.

Olga only has to expose the endpoints for her format, which for `bedrock` are:

```
POST /model/{model-id}/invoke
POST /model/{model-id}/invoke-with-response-stream
```